**Giving every recurring job a single owner**

When people and an AI agent share a workload, each job that comes around repeatedly should belong to one owner. Drafting the list can be handed to the agent, which suggests jobs from the material it has access to, while the final call stays with the humans. Claude Academy's getting-started checklist for human-agent teams calls the resulting document the roster, and agents appear on it too.